# How to build a macOS profile for Claude Desktop on 3P

These steps take a configuration for Claude Desktop on third-party (3P) from one test Mac to a managed profile.

1. **Open the in-app configuration window.** Go to **Developer → Configure Third-Party Inference…**. For most settings this window is easier than hand-editing, because it validates values and shows what each provider requires.

2. **Save the configuration locally.** The window writes to the directory `~/Library/Application Support/Claude-3p/configLibrary/`. Each saved configuration is an `<id>.json` file, and `_meta.json` records which one is applied. API keys in these files are encrypted for the OS user account that saved them, where the app can use the device's secure storage.

3. **Export the profile.** The window exports directly to `.mobileconfig`. For Windows, it exports `.reg`.

4. **Deploy it through MDM (mobile device management).** On macOS the app reads two managed locations:

```text
Machine: /Library/Managed Preferences/com.anthropic.claudefordesktop.plist
User:    /Library/Managed Preferences/<user>/com.anthropic.claudefordesktop.plist
```

   If a Mac ends up with both managed profiles, put every key in the machine profile.

5. **Fully quit and reopen the app.** Configuration takes effect at launch.

**What happens to the local configuration.** The result depends on whether the profile goes beyond the category of settings called app-behavior keys. A profile that sets any key outside that category takes effect, and the values you saved in step 2 are ignored. A profile that sets only app-behavior keys leaves the configuration local and editable by the user, with one exception: the keys that Claude Desktop takes from the managed source alone.